**Q: How does `review-crew / people` know who wrote a commit? Can that be gamed?**

It can. This check, from the pr-review-crew quickstart in Anthropic's claude-quickstarts repository, counts approvals only from people who wrote none of the pull request's commits, so it has to establish authorship. It takes who wrote a commit from the commit's author and committer as GitHub links them. The CI README states two limits of that method. Someone can pass as another person, because the check relies on those links. GitHub also lists at most 250 commits, which caps what the check can see of a pull request's authors.